**`pause_turn`: return the response with nothing after it**

`pause_turn` as the `stop_reason`, on a Claude Messages API response with an unfinished server tool or MCP connector call, means that the application sends the response back with no `user` message following it. A late result (one delivered for an earlier async tool call) should wait until after the next response that isn't paused. The API does accept a late result along with the paused response, but Claude might take it for text in the other tool's output, tell the user, and wait.